# Decision Guide: What to Do Next on a Claude Prompt

Work through these questions in order when a Claude application is not yet meeting its goals.

**Is success defined, and can it be tested?**
If either answer is no, hold off on editing the prompt. Establish clear success criteria and empirical tests first, with help from the Claude docs page "Define success criteria and build evaluations." A first draft prompt is also needed before improvement work starts.

**Is the failing criterion controllable through the prompt?**
Prompt engineering, meaning the revision of a prompt to improve results, suits criteria that the prompt can influence. It is not the best remedy for every success criterion or every failing eval, an eval being a test of output against a criterion.

**Is the problem latency or cost?**
Consider the model choice. Picking a different model is sometimes an easier route to lower latency or lower cost than reworking the prompt.

**Is the prompt the right thing to change?**
Then start with the Claude docs page "Prompting best practices." It is the living reference for all Claude prompting techniques, and it holds model-specific tuning guidance for Claude's latest models. The techniques it covers range from clarity and examples to XML structuring, role prompting, thinking, and prompt chaining.

| Situation | Next step |
|---|---|
| No criteria or tests | Read "Define success criteria and build evaluations" |
| Latency or cost misses its target | Consider a different model |
| Criterion depends on the prompt | Read "Prompting best practices" |